A Safety Case from Anthropic can end because your team answered it, because time ran out, or because Anthropic stopped it early. The beta Safety Cases API, part of the Compliance API, sets `status.type` to `closed` in all three situations and distinguishes them with a reason. A response that Anthropic has received gives `responded`. Seven calendar days from `created_at` without a valid response gives `window_ended`. An earlier ending by Anthropic gives `ended_by_anthropic`. Read these values, which Anthropic can extend, from `status.reason.type`.